`repository_owner` is a claim in the GitHub Actions identity token that a Workload Identity Federation (WIF) rule for the Claude API can match. Adding it under `claims` pins the owner explicitly. It acts as a defense-in-depth check against edge cases in parsing `sub`, the claim that encodes the repository and trigger context.

```json
"claims": {
  "repository_owner": "your-org"
}
```